**Q: Before I automate pool assignment for Claude Tag, what do I need to check so that the call isn't refused?**

Check the destination and the starting point. The Claude Tag API (beta, Claude Enterprise organizations only) lets you put a Slack channel or workspace on a self-hosted runner pool that every member may use, by writing its `ccpool_` ID to `environment_id`.

The destination can't be a restricted pool, one that only some members may use. The channel or workspace also can't be on a restricted pool right now, because changing its environment is refused even when the new pool is open to all. Both cases return `400` with `runner_pool_restricted`, or `slack_channel_set_up_settings_refused` if the request also set the channel up. An organization owner handles those moves in claude.ai. A pool that your organization doesn't have returns `404`.